A lawyer at a software company gets AI drafts that are accurate enough but look nothing like her own memos, so she reworks the headings and structure each time. She wants Claude to pick up her habits.

Mark Pike, Associate General Counsel and product lawyer at Anthropic, handled this with Skills, which are files of instructions, scripts and resources that Claude loads when they are relevant to a task. According to Anthropic's December 8, 2025 article on its legal team, he used Skills for voice and writing style as well as for workflow consistency. His method was to have Claude analyze ten of his recent memos. From those, Claude learned two things: his formatting preferences, and what he typically includes in a product legal brief. The examples came from his own finished work, so the resulting skill reflected how he writes.